**Porting an agent loop to Claude message threads. My old code appends Claude's reply to `messages` and sends the list back. Why does that error now?**

The thread already holds that reply. In the message threads beta (header `message-threads-2026-08-12`), a continue request carries only the messages that are new since the previous response, and one that starts with the previous response returns an error. New messages usually begin with a `user` message, containing either the next user turn or the `tool_result` blocks that answer a `tool_use` in the previous response. The API doesn't compare what you send with what it has stored, so a resent message can end up in the conversation twice or cause an error. Keep your full local history for replays, but send only the new part on continue requests.